**Anthropic-managed egress is where vault secrets get substituted**

Anthropic-managed egress is the point at which Claude Managed Agents (beta) substitutes the secret for a vault `environment_variable` credential. A `cloud` environment has that point, so the credential type is supported there. In a `self_hosted` environment the egress belongs to you, which leaves nowhere to perform the substitution, and the type is not yet supported. Self-hosted sessions can use MCP credentials or a host-side custom tool instead.